**Can plain `client.messages.create` in the Python SDK carry a user profile when my company is the one paying?**

Yes. With Linked billing (part of Claude Platform OAuth, in beta), the `user-profiles-billing-2026-10-01` header is optional on any request without `billing_policy`. Leaving that field out means you, the operator, pay, so the non-beta method works:

```python
import anthropic

client = anthropic.Anthropic()

message = client.messages.create(
    model="claude-opus-5-6",
    max_tokens=1024,
    messages=[{"role": "user", "content": "Hello, Claude"}],
    user_profile_id="uprof_01HV9Z",
)
```

The SDK turns `user_profile_id` into the `anthropic-user-profile-id` header, so the call still counts in that customer's usage. Send it as your operator service account. If Anthropic has limited your organization to billing customers, this request is refused with `linked_billing_required`.